`xhigh` and `max` are effort levels that only certain Claude models support. Effort is the Claude API setting for tokens spent on a response, and Anthropic's Python sweep tries five values:

```python
("low", "medium", "high", "xhigh", "max")
```

Since the available levels differ by model, a developer running the sweep should delete each entry that the chosen model lacks. Anthropic's Effort documentation lists the models that support `max` and `xhigh`.